**Q: Getting "Gateway refused the request" with a 403 in Claude Code. I've run `/login` three times. Should I try a fourth?**

No, another sign-in won't change a refusal. You're signed in through a Claude apps gateway, and either the gateway or the upstream behind it refused your request with a 403. The message says as much:

```text
Gateway refused the request · signing in again won't change this — check with your gateway administrator · API Error: 403 ...
```

Ask your gateway administrator to look up the request. The tail of the message, starting at `API Error:`, carries the refusal the gateway returned, so pass that text along when you ask.